**Postmortem: a stopped Claude Managed Agents session that still had open work**

*Summary.* Our refunds agent runs on Claude Opus 5.5 in Claude Managed Agents with async tools (beta) turned on. In this mode the agent writes short scripts that call its tools, and it keeps working while those calls run. Last week the session reached its budget during a batch of refunds, and our dashboard marked the batch "finished" while one refund call had no result yet.

*Cause 1: we treated a stop as an ending.* A stop halts the agent, and the budget, a refusal, and many errors can each cause one. A stop usually leaves the agent's scripts open. A script counts as open until the server ends it, or until its code has completed and none of its calls is still without a result. The script that made the refund call met neither condition.

*Cause 2: we looked for a script event.* The on-call engineer searched the session's events for the script's status and found nothing. Neither a script nor its output appears in any event. What does appear are the events of each call that runs, with the same types as in a session without async tools.

*Cause 3: we paired events by position.* The dashboard took the event after a call as that call's outcome. With async tools, events from the agent's other work can land between a call and its result.

*Actions.*

1. Show a batch as finished only when each of its calls has a result.
2. Update the client so that it answers every call needing our confirmation or result as soon as that call's event arrives.
3. Review the guidance on using async tools safely, which matters most for risky steps such as payments and deploys.